**What's `data_refreshed_at` for? I ignore it when I calculate Claude per-token rates.**

It caps your date range, so it belongs in the calculation. In Claude's Usage and Cost Analytics API, `GET /v1/organizations/analytics/cost` and `GET /v1/organizations/analytics/usage` each return their own `data_refreshed_at` value. When you divide cost amounts by token counts to get a rate, compare the two values and take the earlier one. Your `ending_at` must fall at or before that moment.

A second rule applies to both ends of the range: `starting_at` and `ending_at` sit on UTC midnights. If the earlier refresh value lands in the middle of a UTC afternoon, the latest usable `ending_at` is the midnight that began that day. Send that same range to both endpoints.